Claude Sonnet 3.7 is a model that Anthropic launched on February 24, 2025. It works in two ways: it can produce near-instant responses, or it can show its extended thinking step by step. The Claude Platform release of that day also added vision support to Claude Haiku 3.5, enabling that model to analyze images, and a token-efficient tool use implementation that improves overall performance when using tools with Claude.